One thousand threads over its life is the limit for a single workflow run in Claude Managed Agents (beta), where a run is one execution of a dynamic workflow started by the agent. Client code shouldn't assume the count always stops at exactly that figure, as a run can end up with more than 1,000 threads. A run that exceeds what the server allows is ended, and its outcome carries `result.error.type: "thread_limit_error"`.